**The event `{"type": "user.interrupt"}` in the Python SDK**

The object `{"type": "user.interrupt"}` tells a running Claude Managed Agents (beta) agent to stop. The example below gives it no field other than `type`. A `user.message` placed after it supplies the new direction. Both fit in the `events` array of one `client.beta.sessions.events.send` call, as long as the interrupt comes first.

```python
client.beta.sessions.events.send(
    session.id,
    events=[
        {"type": "user.interrupt"},
        {
            "type": "user.message",
            "content": [
                {"type": "text", "text": "Drop the refactor and update the changelog."},
            ],
        },
    ],
)
```